`/login` is the Claude Code command for signing in from the terminal with a paid Claude plan. The user first starts the tool with `claude`, then enters `/login`, and approves the request that appears in the browser, completing SSO (single sign-on) if prompted.

```
claude
/login
```

This is the most common way to authenticate and the default for most organizations. Claude Desktop users skip it, since they are already signed in there.